# Questions and Answers: Finishing the Problem Selection Workflow

These answers concern the Skill 9 Meta-Framework of the scientific-problem-selection skill in Anthropic's Bio-Research plugin.

**What happens in the final phase?**
Phase 9, Integration and Synthesis (Skill 8), takes about 3-5 days. The researcher reviews everything produced in Skills 1-7 and shapes it into a cohesive narrative.

**Which materials does it produce?**
The main document is the Integrated Project Plan, 4-6 pages long. Three communication pieces accompany it: a 3-slide presentation deck, a 1-page written summary and the script of a 1-minute elevator pitch. The phase also creates living documents for ongoing use, including the decision tree and the risk matrix.

**Where does the decision tree come from?**
It is a deliverable of Decision Tree Planning (Skill 5), an earlier phase. That phase yields the visual tree itself, the decision criteria at each branch, a schedule for Level 2 evaluations and a protocol for course correction. Its checkpoint is this question: "Have you planned for regular strategic evaluation, not just execution?"

**Is there any reading left to do at the end?**
Yes. Literature Integration Point 6, the search attached to Skill 8, gathers final references for the integrated plan and key papers for each of its sections. It also looks for examples of how field leaders communicate.

**How does a researcher know that the phase is complete?**
The checkpoint has two parts: "Can you communicate your project compellingly in 1 minute, 5 minutes, and 1 page? Do all pieces fit together coherently?"